If a general Claude Platform OAuth (beta) parameter rule conflicts with a rule written for sign-in, the type of request settles the matter. For a sign-in request, the sign-in rule takes precedence. The general endpoints and parameters are still used alongside it wherever no conflict exists. The sign-in rules are collected under the title "Sign-in scopes, tokens, and claims".